**`tool_removal` and `tool_addition` in place of a swap**

`tool_removal` withdraws a tool and `tool_addition` offers it again, which makes them the way to implement a plan or read-only mode on Claude API models with preserved thinking, such as Claude Fable 5.1 and Opus 5.5+. Replacing the `tools` array or the `system` prompt in place edits content that earlier `thinking` signatures recorded. The mode's instructions therefore travel as an appended message, and the prompt stays as first sent.